**Q: Our board chair floated a $2M capital campaign. Before we pay for a feasibility study, is there a quick way to see what that number would actually take?**

Yes. Type the goal into a conversation in the Claude app and ask what the gift pyramid needs to look like. A gift pyramid is the breakdown of a fundraising goal into tiers of gifts, starting with the lead gift (the largest one) and working down. Claude draws it inline as an interactive visual, showing how many gifts each tier needs and how many qualified prospects that realistically takes. It is built for the stage you're at: deciding whether a campaign looks feasible before you say yes to it or commit to a study.